Tomás does the technical setup for his sister's jewelry shop on Etsy. She wants help planning her holiday listings in Claude, and before adding the plugin she has picked, he asks which outside service it links to.

The plugin is Seasonal Planner for Etsy, and its Claude marketplace listing answers him under "What's included". It comes with a connector, meaning a link from Claude to an outside service, named Makebox. The address that Makebox connects to is `mcp.makebox.ai`. That connector is listed alongside the plugin's five skills, which deal with the seasonal calendar, keywords, tag plans, scheduled tag changes and cleanup after a holiday. Tomás can tell his sister the service is Makebox, at `mcp.makebox.ai`.